**Non-streaming Fable 5 call with the refusal middleware: what does it look like, and how do I tell who answered?**

With the Anthropic Python SDK, put the request inside a `with state:` block, where `state` is a `BetaFallbackState` and the client has `BetaRefusalFallbackMiddleware` installed:

```python
from anthropic import Anthropic, BetaFallbackState, BetaRefusalFallbackMiddleware

client = Anthropic(
    middleware=[BetaRefusalFallbackMiddleware([{"model": "claude-opus-4-8"}])],
)
state = BetaFallbackState()

with state:
    message = client.beta.messages.create(
        model="claude-fable-5",
        max_tokens=1024,
        messages=[{"role": "user", "content": "Hello, Claude"}],
    )
print(f"served by: {message.model}")
```

You still request `claude-fable-5`. If Claude Fable 5 refuses the turn, the middleware retries it on Opus 4.8 transparently, with no retry code from you. Read `message.model` to see which of the two served the turn.